**Quotas, models and audit events in the Taktile connector**

A platform owner at a consumer lender gets three questions in one morning: what AI quotas the team has, which AI models it can pick from, and what events have been logged. The team runs its automated decisions in Taktile and has added the Taktile connector to Claude.

The connector's marketplace listing names three tools that line up with those questions:

```
ai__get_quotas
ai__list_models
audit__list_events
```

The first two carry the `ai__` prefix and, by their names, get quotas and list models. The third carries the `audit__` prefix and lists events. They appear in the tool list next to the groups for Taktile Agents (`agents__`) and Case Management (`case_management__`). The platform owner should keep `ai__list_models` distinct from `agents__list_models`, which the Taktile connector lists as its own tool.